**We have a negotiated discount with Anthropic. Does a Managed Agents session budget count our discounted rate, and does it include subagents?**

The cap ignores your discount and includes your subagents. A session budget in Claude Managed Agents (beta header `managed-agents-2026-04-01`) measures model token cost at public list price and sums it over every thread in the session, subagent threads included. Because list price is used whatever discount you have negotiated, the cap triggers at or before the point where your actual charge would reach that amount. You can also check the figure yourself: take the token counts in `session.usage` and apply the public rate card.